**Q: I build our spend dashboards from Anthropic's usage and cost reports. Can I narrow them to Claude Meetings or Claude Science with the TypeScript SDK?**

Yes, both are options in the product filter of the usage and cost reports, though they arrived in different releases of the Anthropic TypeScript SDK. Claude Meetings was added to the product filter in version 1.21.0, released on 2026-12-14. Claude Science followed in version 1.23.0, released on 2026-12-18.

Version 1.21.0 also added chat and session tags to the usage and cost reports. For a dashboard that uses both product filters along with those tags, 1.23.0 is the first version that includes all three additions.